# Change plan: returning a group-restricted plugin to three Bundles

**Background.** In this example, a faulty update dropped an organization-owned plugin from three Bundles. Afterward a resend through the Claude Tag API (beta, Claude Enterprise organizations only) returned `400` with `plugin_not_available`, because the engineering group has its own installation setting for the plugin.

**Go or no-go**

The API can restore the plugin only if the organization has no restriction on changes. The plugin is also judged as a fresh addition. Confirm that the organization owns it or Anthropic publishes it (a member's own plugin is refused), that content scanning doesn't withhold it, and that skills are on in claude.ai. Plugins that Anthropic publishes for Claude Tag skip the skills test. For a plugin from one of Anthropic's marketplaces, that marketplace must not be hidden, and some plugins first need the marketplace added or an approval in claude.ai.

**Steps**

1. Record every blocking setting: group installation settings, an administrator's `not_available` on the plugin, and an administrator's `not_available` marketplace default if the plugin has no organization-wide setting. Ignore a `not_available` that shows only because nobody chose a value.
2. Clear those settings. More members may be able to get the plugin from this point.
3. For each Bundle, call Get Bundle Plugins, append the ID and send the full list to Update Bundle Plugins.
4. Reapply the recorded settings only after all three Bundles hold the plugin.

**Verification**

Test in a session started after the update, since new sessions use the new list. A session that kept running won't gain the restored plugin. A session older than the removal is also a poor test, because it might have kept the plugin throughout.